# Recipe: Keep Test Traffic Off Priority Tier with `standard_only` (Claude Python SDK)

**Goal.** A test script should call Claude Opus 4.8 without spending the Priority Tier capacity that production depends on.

**Applies to.** Organizations with an existing Priority Tier commitment on the Claude API. Priority Tier requests are prioritized over all others. Service tiers are legacy, and new commitments are not sold.

**Background.** The `service_tier` parameter of the Messages API decides which tiers a request may use. Leaving it out means `"auto"`, which uses Priority Tier capacity if it is available and falls back to your other capacity if not. A test script that omits the parameter can therefore draw on the commitment. The other accepted value, `"standard_only"`, uses only standard tier capacity.

**Code.**

```python
import anthropic

client = anthropic.Anthropic()

def ask(text, tier):
    message = client.messages.create(
        model="claude-opus-4-8",
        max_tokens=1024,
        messages=[{"role": "user", "content": text}],
        service_tier=tier,
    )
    print(message.usage.service_tier)
    return message

ask("Summarize today's test plan.", "standard_only")  # test traffic
ask("Hello, Claude!", "auto")                         # production traffic
```

**Check the result.** The response `usage` object reports the assigned tier in `service_tier`, alongside `input_tokens`, `output_tokens`, `cache_creation_input_tokens` and `cache_read_input_tokens`. In Python it is `message.usage.service_tier`, and a request assigned to Priority Tier shows `priority`.

**Trade-off.** The test calls run on the standard tier, the default service tier for all Claude API requests. The API prioritizes them alongside all other requests with best-effort availability, so they give up the precedence that Priority Tier provides.